The singular `provider` argument belongs on resources and the plural `providers` argument belongs on modules. Both select an aliased block of the Anthropic Terraform provider, and with it a Claude API identity. For the full pattern, with a module used twice, see the `managed-agents/multiple-identities` example in the `anthropics/terraform-provider-anthropic` repository.

```hcl
resource "anthropic_workspace" "research" {
  provider = anthropic.admin
  name     = "research"
}

module "research" {
  source    = "./modules/research"
  providers = { anthropic = anthropic.research }
}
```